Nadia maintains a search server built on the Model Context Protocol (MCP). Her CI job fails whenever p99 latency tops a fixed 250 ms, and every few releases she edits that number because the server has changed. What she really wants to ask is whether a build is any worse than the last release.

The MCP Inspector's load test answers that with a baseline comparison. An absolute threshold such as `--load-max-p99 250` has to be picked, then re-picked as the server changes. A baseline gates on "no worse than last time" instead: Nadia saves the summary of one run and compares later runs against it.

On the release, she runs the Inspector CLI with `--load` and `--format json` and redirects the output to `baseline.json`. Later runs repeat the same settings and add `--load-baseline baseline.json`, plus `--load-max-regression 10%` to fail on a regression.